Working Memory is one of the properties of AI models taught in Claude Academy's AI Capabilities and Limitations course. It describes the fact that a model has a fixed-size workspace, called the context window, which holds everything the model is paying attention to. Material inside the context window is available for the model to attend to. Material outside it is not available at all.